To place Claude's generated context in front of a document chunk in Python, build a `prompt` string that contains the document text and the chunk and asks Claude to situate the chunk, then run these lines:

```python
messages = []
add_user_message(messages, prompt)
result = chat(messages)

return result["text"] + "\n" + text_chunk
```

Here `add_user_message` and `chat` are the example's own helpers for adding the prompt to the message list and sending it. The context comes first and the chunk follows the newline. These lines end `add_context(text_chunk, source_text)`, the basic contextual retrieval function in the Claude Academy course "Claude with Amazon Bedrock".